# How to compact an agent's conversation with the Claude API in Python

These steps use server-side compaction, a beta feature of the Claude API in which Claude summarizes a long conversation so that the summary can replace the old messages. They assume your agent keeps its messages in a list called `history`.

**Step 1: Send one extra request for the summary.** Add the `compaction` setting, pass the entire conversation, and reuse the system prompt and tools from the agent's other requests so that Claude knows what the agent is working on. The beta header `compact-2026-09-04` switches the feature on.

```python
summary = client.beta.messages.create(
    model="claude-opus-5-5",
    max_tokens=16000,
    betas=["compact-2026-09-04"],
    system=system,  # the same system prompt
    tools=tools,  # the same tools
    messages=history,  # the whole conversation
    compaction={"type": "summarize"},
)
```

**Step 2: Check `stop_reason`.** In place of a normal reply, the API returns one compaction block, which holds the summary in plain text. A summary isn't guaranteed on every attempt, so move to step 3 only when `stop_reason` is `"compaction"`.

**Step 3: Replace the history.** Drop everything in `history` and put two messages there. The first is an assistant message carrying the compaction block, unchanged. The second is the next user message for Claude.

```python
history = [
    {"role": "assistant", "content": summary.content},  # the block, as it came
    {"role": "user", "content": "Keep going with the task."},
]
```

**Step 4: Keep sending the header.** Each later request carries the compaction block in its messages, so each one also needs `betas=["compact-2026-09-04"]`. The header is not limited to the request that asked for the summary.